Copying a response from a supported Claude model and pasting it into another document does not leave its machine-readable mark behind, and the mark may survive some editing too. This happens because the mark lives in the text itself. Nothing about it is visible to the reader, and the response means the same, reads the same, and has the same quality as it otherwise would. This mechanism is Claude's embedded watermark. Heavy editing, paraphrasing, translation, or a very short passage can leave it undetectable.